**`~/.claude/skills/synced/`**

`~/.claude/skills/synced/` holds files for skills that Claude Code downloaded from a user's claude.ai account. The sync is one-way: Claude Code downloads these skills and never uploads them. An edit to a file under this folder, whether made by the user or by Claude, isn't saved to the claude.ai account, and a later sync can overwrite or remove it. The way to change a synced skill is to update it on claude.ai, after which the next sync downloads the new version.